**`InternalServerException` means HTTP 500 only, right? So I need more handlers for the other server-side failures?**

It's wider than the name suggests. In the Claude API Java and PHP SDKs, `InternalServerException` catches every 5xx response, including 500, 504, and 529. Ruby's counterpart is `InternalServerError`, and Rust matches the same group with `CallError::Api(error) if error.is_server_error()`.

One handler is enough if all server errors get the same treatment. To single out 504 or 529, put those handlers above it:

```java
} catch (GatewayTimeoutException e) {
    // 504
} catch (OverloadedException e) {
    // 529
} catch (InternalServerException e) {
    // remaining 5xx
}
```

The same ordering applies in PHP and Ruby, and in Rust the first matching arm wins.